**The last day of the quarter went missing**

A finance analyst pulls first-quarter activity for her company's Claude chat projects, gives March 31 as the end, and finds that March 31 is not included. On the Claude API's Get Chat Project Usage endpoint (`GET /v1/organizations/analytics/apps/chat/projects`, Claude Enterprise plan, `read:analytics` key), `ending_date` is the exclusive end of the range. The full quarter needs this query:

```
?starting_date=2026-01-01&ending_date=2026-04-01
```

The value is a UTC date in YYYY-MM-DD format and is valid only together with `starting_date`. It can be at most 366 days after `starting_date`. Because data is typically available with a 1-day lag, it can also be at most today. When she omits `ending_date`, it defaults to today. That default is resolved once, when the first page is served, and reused for the rest of the pagination sequence, so the range stays fixed if paging continues past midnight UTC.